**The unchanged-content check for an LLM gateway**

The check for unchanged request content in a Claude Desktop on 3P deployment is a comparison of two requests: the one your LLM gateway received from the session and the one it sent on to the provider. Look at `system`, `tools`, and `messages` in both. Their content should be identical, with `cache_control` markers as the only exception. The result matters on models with preserved thinking, where the provider can reject a request whose earlier content has changed.